# How to recheck an offering's classification before a product change

Adding a feature can change the classification of an offering built on Claude Platform. A promptable offering accepts open-ended instructions from your customers ("end customers") and returns open-ended output, while a non-promptable one reliably limits at least one of the two. The distinction matters when you offer Enterprise Frontier Safeguards (EFS) or, on certain models, zero data retention (ZDR).

**1. See whether the change calls for a new classification.** Classify again before you:

- Add a chat box, a custom instructions field, or an API
- Show Claude's output where only your own data used to appear
- Let people edit or extend a result by prompting
- Accept a new kind of content, such as links or file uploads

**2. Ask the two questions about the changed offering.** Can end customers instruct Claude in their own words? Can they get back whatever they ask for? Yes to both means promptable.

**3. Confirm what backs each "no."** Non-promptable status rests on guardrails that enforce the limit in your product. If a system prompt is all that holds the limit in place, the "no" doesn't count.

**4. Look up the rules for the result.** What an offering must meet to serve end customers with EFS follows from its classification, and the two kinds have separate requirements. Consider a fraud check that shows only "approved" or "declined." With EFS on Claude Platform, it can serve end customers who aren't eligible. An open chat added to the same product is classified separately as promptable, and each of its end customers must be eligible when you first serve them with EFS.

**5. Ask about ZDR.** Promptable offerings follow the same eligibility rule for ZDR. For a non-promptable offering, ask your account team how the eligibility check applies.